**`"oversized_image": "error"` (Claude Messages API)**

Setting `oversized_image` to `"error"` in an image block's `transformations` object makes the server reject the request when the image exceeds the model's maximum image size. The response is a 400 error that names the image's dimensions and the largest dimensions that fit. Unlike the default, `"downsize"`, this value never scales your image down silently, and you can resize it deliberately.

```json
{
  "type": "image",
  "source": {"type": "file", "file_id": "<file ID>"},
  "transformations": {"oversized_image": "error"}
}
```